A government-owned rail enterprise is building a timetable planning tool on Claude. Its developer heard that public bodies can leave out registration information when applying to Anthropic, and he intends to skip those fields.

In the Enterprise Frontier Safeguards (EFS, in beta) application, that shortcut doesn't extend to his employer. A separate legal entity, or a government-owned or controlled lab, enterprise, or fund, still gives its registration details. He should ask the legal team for the registration country, number, and date.

A colleague at a transport agency faces a different snag: the Verification Portal, Anthropic's site for applying to programs, asks her government agency for a business check. She shouldn't begin it right away. An agency that sees this request asks its account team or contacts Anthropic support before starting the check.